**`text` and `tool_use` content for another provider's turn**

`text` and `tool_use` are the content types to use when a model from another provider takes a turn in a Claude conversation. Add that turn at the end of the history. On Claude models with preserved thinking, such as Claude Opus 5.6 and Claude Sonnet 5.5, a thinking block is tied to what came before it, and a turn added this way leaves Claude's earlier thinking blocks valid.